Oluwaseun sends a long automated job to the background in Claude Code partway through and expects it to continue from the saved handoff. After an update, he finds that the job resumes by way of an approval step.

Claude Code 2.1.300 changed how background sessions treat a carried workflow, meaning a workflow brought along into the background session. Previously the session ran that workflow from the handoff file. Now it resumes the workflow through the Workflow tool's approval instead.

For Oluwaseun, the handoff file is no longer what the workflow runs from. Resuming goes through the approval of the Workflow tool, so that approval is the place to look when he checks how a carried workflow restarted in a background session on 2.1.300 or later.